**Worked example: reading the metrics in one Claude Code Analytics API record**

The Claude Code Analytics API (Admin API, available on the Claude API) returns daily Claude Code usage as records. This excerpt shows the metric portion of one record, trimmed to a single tool:

```json
{
  "core_metrics": {
    "num_sessions": 5,
    "lines_of_code": { "added": 1543, "removed": 892 },
    "commits_by_claude_code": 12,
    "pull_requests_by_claude_code": 2
  },
  "tool_actions": {
    "edit_tool": { "accepted": 45, "rejected": 5 }
  },
  "model_breakdown": [
    {
      "model": "claude-opus-5-6",
      "tokens": {
        "input": 100000,
        "output": 35000,
        "cache_read": 10000,
        "cache_creation": 5000
      },
      "estimated_cost": { "currency": "USD", "amount": 113 }
    }
  ]
}
```

Start with `core_metrics`. The actor, meaning the user or API key in question, started 5 distinct sessions. Across all files, Claude Code added 1543 lines and removed 892, a net change of 651. The 12 git commits and 2 pull requests are those made through Claude Code's own commit and PR functionality.

Next comes `tool_actions`, which counts the tool proposals that the user accepted or rejected. The Edit tool had 45 accepted out of 50 decided, an acceptance rate of 90 percent. A full record has the same `accepted` and `rejected` pair for `multi_edit_tool`, `write_tool` and `notebook_edit_tool`, which correspond to MultiEdit, Write and NotebookEdit.

Last is `model_breakdown`, an array with an entry for each Claude model used. This record lists only `claude-opus-5-6`, with 100,000 input tokens, 35,000 output tokens, 10,000 cache read tokens and 5,000 cache creation tokens. The estimated cost is expressed in US cents, so an `amount` of 113 equals $1.13. The `currency` field reads `USD` in every response.